Classification comes before root-cause tracing in Anthropic's GL Reconciler agent plugin, found in the `anthropics/financial-services` repository. First the gl-recon skill classifies a break, that is, a disagreement between the general ledger (GL) and the subledger. The next step takes one break row, with its key, GL values, subledger values, bucket and likely cause, and traces it back to the entries behind it. That second step is the break-trace skill, which is meant to run only once gl-recon has done its classification.